A developer at a used-furniture marketplace has thousands of listings that need tidy product descriptions. Nobody is waiting on the screen for them, so the developer wrote a script that sends Claude one request, waits for the answer, and then sends the next.

Batch processing on Claude Platform, also called Message Batches, fits this job. It runs many Messages API requests asynchronously and returns one result for each request. In the Python SDK, the developer builds a list named `requests`, in which every item has a `custom_id` and `params`, and submits it:

```python
client = anthropic.Anthropic()
batch = client.messages.batches.create(requests=requests)
print(batch.id)
```

Once the batch has ended, `client.messages.batches.results(batch.id)` yields the entries. Each listing has its own result, and the entry's `custom_id` shows which listing it belongs to.